**Projects (Claude Code, public beta)**

Projects is a Claude Code feature in which Claude coordinates a stream of related work from one ongoing conversation. Claude runs each task in its own separate session, and that session is called a thread. A session is a conversation with its own independent context window. The Projects feature is in public beta.